**Diff of browser use models, bedrock-runtime vs. Claude Platform on AWS?**

The diff is two lines long. Amazon Bedrock (bedrock-runtime) lists Claude Mythos 5.2 and Claude Mythos 5.1 for the browser use tool, and Claude Platform on AWS lists neither. The other 11 models match on both platforms through the Messages API:

- Claude Fable 5.2, 5.1, and 5
- Claude Opus 5.6, 5.5, 5, and 4.8
- Claude Sonnet 5.6, 5.5, and 5
- Claude Haiku 5.5

That makes 13 models on bedrock-runtime and 11 on Claude Platform on AWS. Claude Mythos 5 isn't part of the difference, since both platforms leave it out.